**Where do I set the max spend per advisor call? I'm worried my agent will escalate constantly.**

No per-consultation cap exists. In Claude Managed Agents (beta header `managed-agents-2026-04-01`), tokens used by the advisor, the more capable model your agent consults mid-turn, are billed in addition to the working model's tokens, and consultation spend is bounded only by the consulting turn. Put a budget on the session so that too much escalation pauses at a known ceiling. In Python, with `designer` and `env` as an agent and environment you already created:

```python
session = client.beta.sessions.create(
    agent=designer.id,
    environment_id=env.id,
    budget={"type": "limit", "max_list_cost": {"currency": "USD", "amount": "500"}},
    betas=["managed-agents-2026-04-01"],
)
```

The amount is in cents, so `"500"` means $5.